A tutoring company sends thousands of student essays a day through the Claude API. Its backend developer knows that Anthropic runs safety classifiers on traffic, so she sizes a log pipeline for one audit entry per essay and expects a flood.

She can plan for far less. Access Transparency, available to eligible customers, records when Anthropic personnel view covered prompt and response content, and it writes `anthropic_access` events to the Compliance API Activity Feed. Those events represent human access only. Anthropic's automated safety systems and classifiers keep processing content as part of normal operation, and that work produces no `anthropic_access` event.

If a classifier runs on an essay and nobody looks at it afterward, no `anthropic_access` event is written. One appears only when a human reviewer subsequently views the content. Her event volume therefore follows human views, not classifier runs.